A lab manager tracks months of hand-entered sample measurements in an Excel sheet. She would like Claude to fill in a column of calculated results, but she is nervous: some cells in that area already hold readings that took real bench time to collect, and a careless fill could wipe them out.

Claude for Excel, the add-in for Pro, Max, Team, and Enterprise plans, includes overwrite protection for this situation. Claude warns her before overwriting existing data, to avoid accidental data loss. The add-in handles this for her as part of managing the session.

So she asks for the calculated column in ordinary words. If the request would replace cells that already contain data, the warning comes first, and she can read it before anything is overwritten. She still reviews the changes before finalizing the sheet.